**Q: I run a small shop and I'm looking at the ChargebackDesk plugin for my Stripe disputes. I assumed the finished response gets sent right from inside Claude. Is that how it works?**

No. According to the ChargebackDesk listing in the Claude marketplace, the response is sent from ChargebackDesk's website. The listing describes three things the plugin lets you do: see each Stripe dispute, gather evidence from your own records, and review the response. For the sending step it names two triggers, your own tap or Autopilot. The exact wording is "It is sent from our website, by your tap or Autopilot," where "our" refers to ChargebackDesk. Whichever of the two triggers is used, the listing places the sending on ChargebackDesk's website.